**Is there a way to handle my email marketing without leaving Claude?**

Yes. Migma is a plugin listed on the Claude marketplace at claude.com/marketplace/plugins/migma, and its listing describes it as a way to run your entire email marketing from Claude. It designs email campaigns that match your brand, and it sends them when you give approval. The listing also claims that Migma "gets better with every send." That is Migma's own description of its product. To start using it, the marketplace page has an "Add to Claude" button.